A parser that treats the first content block as thinking will misread some Claude API responses even with adaptive thinking set. One such response starts directly with the tool call and has no `thinking` block anywhere in it. That shape is the normal result when the request forced tool use through `tool_choice`, because thinking is skipped for the forced call. It arises only on models whose adaptive thinking accepts forced tool use; certain models are excluded, and manual extended thinking supports no forcing.